For Claude to find a set of packaged instructions and then apply them successfully, those instructions need to be short, clearly organized and proven against real use. These are the marks of a well-authored Agent Skill on Claude Platform. A developer reviewing a draft `SKILL.md`, the Skill's main instruction file, can check it on all three counts: whether the wording is concise, whether the structure is sound, and whether the Skill has been tried on real usage.